Zero data retention (ZDR) eligibility for structured outputs on Claude Platform is listed as qualified. Structured outputs is the feature that makes Claude's response follow a JSON schema sent with the request. Under its ZDR terms, prompts are not stored and Claude's outputs are not stored. The JSON schema is the one item that is cached, and it is kept for up to 24 hours since last use. Restrictions apply to Covered Models.